**A server answered my MCP client with error -32022. What is that, and are the unused numbers near it free for my own errors?**

Code `-32022` is `UnsupportedProtocolVersion`. It is one of three error codes that Model Context Protocol (MCP) specification version 2026-07-28 defines:

| Code | Name |
| - | - |
| `-32020` | `HeaderMismatch` |
| `-32021` | `MissingRequiredClientCapability` |
| `-32022` | `UnsupportedProtocolVersion` |

The nearby numbers are not free. The sub-range `-32020` to `-32099` is reserved for the MCP specification, which alone defines codes there and records them in its schema. An implementation MUST NOT emit a code from this sub-range that the specification doesn't define, and it MUST use each defined code only with its specified meaning. Your own codes SHOULD go outside `-32768` to `-32000`.